An online wine shop runs a sommelier agent on Claude Managed Agents, and the agent saves each shopper's tastes as entries in a memory store. The merchandising team wants a feed showing whenever an entry is rewritten, so a developer searches the Console's webhook event list for something that fires on edits.

No such event exists. Managed Agents webhooks, the signed HTTPS notifications Anthropic POSTs when a resource changes state, deliberately have no `memory_store.updated` type. Individual memories and memory versions emit no webhook events at all. The store itself produces only `memory_store.created`, `memory_store.archived` and `memory_store.deleted`, and a deletion cascades to the memories and versions without per-memory events.

To build the feed, the shop polls the memory-versions endpoints and compares each result with what it saw on the previous poll. Webhooks remain useful for learning that a whole store was created, archived or removed.